**Q: I'm new to this. Most of our written knowledge lives in Notion and Google Drive. Is there a documented way to let Claude Tag reach those?**

Yes, both are covered. Claude Tag has connection guides for two services in its knowledge and docs category: Notion and Google. The Connect Google guide covers Drive, Calendar and Gmail, and Connect Notion handles Notion. Each guide tells an admin which dedicated account to create, which credential to enter, and which URL to allow. Take the dedicated account seriously here. Use something like `claude@yourcompany.example.com` and not your own login, because whatever the account can reach is available to every member of the channels where the connector applies.